**Animations in Claude-generated UIs: CSS or a library? And how much is too much?**

That depends on the stack. In the Claude Cookbook's frontend aesthetics prompt (October 2025), CSS-only solutions take priority for HTML, and the Motion library is the choice for React when it is available. On quantity, the prompt has Claude use animations for effects and micro-interactions but concentrate on high-impact moments. It says one well-orchestrated page load with staggered reveals creates more delight than scattered micro-interactions, and it names the CSS property `animation-delay` for the staggering. For a plain HTML page, then, ask Claude for a CSS-only load sequence in which elements appear one after another, instead of many small unrelated effects.